**Q: Once a Safety Case file expires in our S3 bucket, is it gone that day? And how would I get rid of one immediately?**

No, it stays for a while as an earlier version. In an Amazon S3 bucket used for Enterprise Frontier Safeguards (beta) customer-owned storage, `ReviewExpiryDays` sets the days until Safety Case files and your team's responses expire. A file that has expired, been replaced, or been deleted remains as an earlier version for that same number of days again. With the default of 2,555, that means another 2,555 days. Summaries are shorter-lived: their earlier versions last at most 3 days. To remove a file at once, delete all of its versions.